**`read_only` versus the default when attaching a memory store**

`read_only` attaches a memory store to a Claude Managed Agents (beta) session without letting the agent write to it. You have to choose it, since `read_write` applies by default. Prefer `read_only` whenever the agent reads untrusted input of any kind, such as uploads, emails or search results that people outside your team wrote. The exception is an agent that must write to the store. The risk being managed is that later sessions read whatever was saved as trusted memory.